**`MCP_INSPECTOR_DAEMON_DIR`**

`MCP_INSPECTOR_DAEMON_DIR` is the directory that holds the socket, lock, token and log of the daemon behind `mcpdo`, the experimental Model Context Protocol (MCP) client in `@modelcontextprotocol/inspector`. It defaults to `MCP_STORAGE_DIR` when that variable is set, and to `~/.mcp-inspector` otherwise. `mcpdo private` sets it. `mcpdo` reads this variable in addition to the catalog, storage and secret-store variables that the other MCP Inspector clients read.